**Keeping Claude away from one connector tool in Slack**

To make sure Claude leaves a specific tool untouched while it works on a Slack channel task with someone's own claude.ai connectors (personal connectors, in Claude Tag terms), there is a permission that both individuals and organizations can apply. A member can choose it for themselves, and an Owner can choose it for everyone in the organization. The outcome in the thread is identical whoever sets it: Claude won't use the tool. The permission is **Blocked**.